**Q: I administer our Claude tools on Amazon Bedrock and don't write agents. A colleague told me the Tokenomics webinar has a part on spend controls for people like me. Did they get that right?**

They did. The first of two before-and-after cost comparisons in "Tokenomics on AWS: Control and optimize your Claude spend," a technical webinar from Anthropic and AWS scheduled for October 21, 2026, covers admin setup, spend controls and default model settings. It applies to Claude Code, Claude Enterprise and Claude Desktop on Amazon Bedrock. The listed takeaways include setting up admin and spend controls for those three products and choosing default models and settings that keep cost in check.